A spreadsheet that Claude saved as `/tmp/summary.xlsx` during code execution on the Claude API never appears among the returned files, yet it still exists in the container. One follow-up request can fix this. Send the earlier response's container ID in the top-level `container` parameter and ask Claude to run a copy:

```bash
cp /tmp/summary.xlsx "$OUTPUT_DIR/" && ls "$OUTPUT_DIR"
```

The file now sits at the top level of `$OUTPUT_DIR`, the directory whose files the tool captures and returns.